**Eno.vn plugin for Claude Code: what tasks does it actually cover?**

The Eno.vn plugin handles five groups of tasks on eno.vn, a marketplace in Vietnam:

- It finds listings to buy or rent.
- It posts new listings and edits existing ones.
- It syncs a catalogue.
- It reads views, leads and ad results.
- It manages webhooks.

The first of these serves buyers and renters, while posting, catalogue sync and performance figures are part of running an eno.vn shop. All of it is done from Claude Code through eno.vn's hosted MCP server.